**Q: I'm setting up workload identity federation for the Claude API and wanted to call my issuer "GitHub Actions (Prod)". A teammate also got a 409 while adding one. What are the naming rules?**

A federation issuer's `name` is a slug identifier that the admin chooses. It may contain lowercase letters, digits and hyphens, and it runs from 1 to 255 characters. "GitHub Actions (Prod)" breaks that format with capitals, spaces and parentheses, while `github-actions-prod` fits it.

The name also has to be unique within your organization. When a request to the beta endpoint `POST /v1/organizations/federation_issuers` uses a name that another issuer in the organization already has, the Claude API returns HTTP 409, so have your teammate check for a duplicate and pick a different slug.